Dmitri maintains the reporting database for a hotel chain. His question-to-query tool was fine on a small demo, but the real database has a far more tangled set of tables, and he would also like a way to refine a generated query instead of accepting the first draft.

These are two separate needs, and the Claude Cookbook guide "Text to SQL with Claude" (published September 23, 2024) covers each with its own technique. For more complex database systems and schemas, it uses RAG, short for Retrieval Augmented Generation. For refining results, it uses self-improvement, which means iterating on the queries that Claude outputs. Dmitri should study the part titled "Implementing RAG for Complex Database Schemas" for the first problem and "Implementing Query Self-Improvement" for the second. The guide's Python code uses the model `claude-sonnet-5-5`.